**Generating three athlete test cases**

Testing a one-day meal plan prompt calls for sample athletes, each with a height, weight, goal and dietary restrictions. Claude Academy's "Claude with Amazon Bedrock" course produces three of them with this Python call on a `PromptEvaluator` object, the course's evaluation pipeline class:

```python
dataset = evaluator.generate_dataset(
    task_description="Write a compact, concise 1 day meal plan for a single athlete",
    prompt_inputs_spec={
        "height": "Athlete's height in cm",
        "weight": "Athlete's weight in kg",
        "goal": "Goal of the athlete",
        "restrictions": "Dietary restrictions of the athlete"
    },
    num_cases=3
)
```

The dictionary that pairs every input name with its description is the `prompt_inputs_spec` argument of `generate_dataset`.